The Code with Claude session "The Thinking Lever" lists three topics in its description. The first is thinking budgets, the second is effort levels, and the third is the set of tradeoffs involved when a developer chooses how much Claude reasons for a task. Those tradeoffs are named along three dimensions: cost, latency and quality.